**How does Anthropic know the AI Fluency Index patterns aren't just a quirk of which day or which country the chats came from?**

The evidence is stability along two dimensions. In the February 2026 AI Fluency Index, which tracked 11 observable collaboration behaviors in Claude.ai conversations, most rates varied by only 1–5 percentage points across the days of January 20–26, 2026. Across English, French, Spanish, Chinese, Japanese, and German, most varied by 3 percentage points or fewer. Anthropic says these findings together suggest consistent habits in how people engage with AI, not artifacts of timing, day of week, or linguistic and cultural context. The comparison was by language group, and a one-week sample cannot capture seasonal or longitudinal effects.